# Study questions: tool spans in Claude's OpenTelemetry traces

Claude tracing produces SDK spans in your process and API spans on Anthropic's side (Claude API only, delivered to a destination registered in the Console). Both are in beta, so names and attributes can change between versions.

**What is the minimum Python code that yields a traced tool loop?** Mark a function with `@beta_tool`, then build and run the SDK's tool runner inside a span from your OpenTelemetry tracer:

```python
import json
from anthropic import beta_tool

@beta_tool
def get_weather(city: str) -> str:
    """Get the current weather for a city."""
    return json.dumps({"city": city, "temp_c": 18, "conditions": "fog"})

with tracer.start_as_current_span("weather_question"):
    runner = client.beta.messages.tool_runner(
        model="claude-sonnet-5-5",
        max_tokens=500,
        tools=[get_weather],
        messages=[{"role": "user", "content": "Weather in San Francisco? One sentence."}],
    )
    final = runner.until_done()
```

**Which span kind does `get_weather` produce?** You defined it and an SDK tool runner ran it, so it is `anthropic.custom_tool_use get_weather`. That kind exists only among SDK spans.

**What changes if the tool comes from an MCP (Model Context Protocol) server?** The name becomes `anthropic.mcp_tool_use <name>`, whether the SDK's MCP helpers or the Claude API's MCP connector ran it.

**Where would `web_search` or `bash` appear?** A server tool such as `web_search`, or a Managed Agents prebuilt toolset tool such as `bash`, is run by the API and recorded as `anthropic.tool_use <name>`, an API-only span. Its parent is the request's SERVER span on the Messages API, or the turn span in a Managed Agents session.

**How do you match a tool execution to the requests around it?** Join on `gen_ai.tool.call.id`. With content mode recording messages, that `toolu_` ID also appears on the `tool_call` part in the preceding request's output and on the `tool_call_response` part in the following request's input.